**Pressing a button and choosing an option from a test**

For her design team, Aiko built a Claude Code mod whose pane has a size picker and a button. A refactor once broke the picker, and nobody noticed until a colleague tried it. She wants both controls exercised automatically.

The mod test kit, `claude-code/testing`, covers this. `$.ui.mount` draws the pane through the mod's `ui.render` hook and returns a handle. On that handle, `press` presses the `Button` that has a given key, and `select` picks the option with a given value in the `Select` that has a given key.

```typescript
// ui is the handle returned by await $.ui.mount(...)
await ui.select({ key: 'size', value: 'large' })
await ui.press({ key: 'more' })
```

The keys `size` and `more` are the ones the mod assigned to those elements. Each call resolves after the mod's handler finishes, so Aiko can assert right afterwards and run the file with `claude plugin test`.